A project manager at a toy retailer is drawing up milestones for a customer assistant, from nothing to launch. She asks her developers in what order the work should go.

The README of commerce-builder, the Claude Code plugin in anthropics/commerce-agents, lays out a four-step path:

1. Run `/scaffold-commerce-agent`, then wire the backend methods it stubbed. With an agent already running, use `/review-commerce-agent` and the rows it converts.
2. Run `/add-commerce-flow` for each flow in the v1 index.
3. Run `/author-commerce-evals`, and re-record after every prompt, skill, or runtime change.
4. Deploy per the repository's `docs/deployment.md`.

Her team has no agent yet, so it starts with the scaffold. The second step repeats because the command adds one flow per run. Re-recording in the third step recurs with each such change, so it belongs in her plan as ongoing work.